**Q: So if I fill in the whole template from the anthropics/healthcare clinical-trial-protocol skill, my IND submission is basically done, right?**

No. FDA-Clinical-Protocol-Template.md warns that the clinical trial protocol template is just one piece of the information required for an Investigational New Drug (IND) or Investigational Device Exemption (IDE) submission. Completing it gives you a protocol, which is only part of the package.

For complete details, the template sends readers to the Code of Federal Regulations (CFR). IND submissions are covered by 21 CFR Part 312, "Investigational New Drug Application," and IDE submissions by 21 CFR Part 812, "Investigational Device Exemptions." Since yours is an IND, Part 312 is the one to read.